**`reach` reflects the rules at storage time**

A plugin version's `reach` value (`remote`, `privileged`, or `contained`) summarizes how far the version extends on members' machines and beyond. In the Claude Enterprise Plugins API, the server normally determines this value at the moment the version is stored, applying whichever rules were in force then. The value on an older version may therefore be narrower than what the version really does. A `contained` label on a version stored long ago, for example, can be an understatement.